**Q: I assumed Anthropic rubber-stamps whoever we mark as EFS eligible. Do I really need a failure branch?**

You do. Marking a user profile as eligible for Enterprise Frontier Safeguards (EFS) leaves the decision with Anthropic, which usually answers within seconds and can still decline a customer you marked. The speed doesn't make approval automatic.

A decline appears as `rejected` in `programs.efs.status`, and the same value appears when approval is withdrawn. Your failure branch should serve that customer as a customer without EFS. Don't build a retry that marks the profile a second time, since marking again has no effect on a `rejected` status.